# How to move from `enumNames` to a titled single-select enum

Older Model Context Protocol (MCP) elicitation schemas label enum values with the non-standard `enumNames` property. Proposal SEP-1330, created 2025-08-11, kept that style as legacy and defined a titled alternative. These steps follow the meta-schema in the proposal's appendix.

**1. Identify the legacy schema.** `LegacyEnumSchema` requires `type` as the constant `"string"` and `enum` as an array of strings. `title`, `description` and the string array `enumNames` are optional.

```json
{
  "type": "string",
  "title": "Color Selection",
  "enum": ["#FF0000", "#00FF00", "#0000FF"],
  "enumNames": ["Red", "Green", "Blue"]
}
```

**2. Pair each value with its name.** Write one object per choice. The string `const` carries the enum value, and the string `title` carries its display name. Both are required, and the object can hold nothing else.

**3. Put the objects in `anyOf`.** `TitledSingleSelectEnumSchema` requires `type` (`"string"`) and `anyOf`, with `title` and `description` as optional strings.

```json
{
  "type": "string",
  "title": "Color Selection",
  "anyOf": [
    { "const": "#FF0000", "title": "Red" },
    { "const": "#00FF00", "title": "Green" },
    { "const": "#0000FF", "title": "Blue" }
  ]
}
```

**4. Remove leftover keys.** The legacy definition does not set `additionalProperties: false`, but the titled definition does, so `enum`, `enumNames` and any other unlisted keys must go.

**5. Confirm the keyword.** The titled single-select example in SEP-1330 uses `oneOf`, whereas its meta-schema uses `anyOf`. The proposal is Final and preserved as a historical record, so follow the current MCP specification and its changelog.